Before recommending add-ons to colleagues, an IT coordinator at a design studio keeps a short note of what each one exposes to Claude. He is writing the entry for the file-sharing plugin the designers asked for and needs the exact list of its tools.

For the WeTransfer plugin for Claude, the list has one entry. The plugin provides a single tool, named `send_files`. His note can be brief: the plugin uploads files from the chat to WeTransfer and returns a shareable download link, or WeTransfer emails the transfer to recipients from the user's own account. The marketplace listing also says the assistant only ever gets permission to send files on the user's behalf, and `send_files` is the only tool it names.